**Decision guide: Claude Opus 5.6 or Claude Opus 5.5 as advisor on Google Cloud**

With the advisor tool, a beta feature of the Messages API, a lower-cost executor model consults a higher-intelligence advisor model for a plan or course correction. Suppose you are building on Claude Models on Google Cloud (Anthropic managed) and want an Opus model in the advisor role.

Start with platform support. Six Opus versions are listed for the advisor tool's Messages API beta on that platform: Claude Opus 4.6, Claude Opus 4.7, Claude Opus 4.8, Claude Opus 5, Claude Opus 5.5 and Claude Opus 5.6. Both candidates in this comparison are available.

Data retention is the next test. The advisor tool qualifies for zero data retention (ZDR), but Covered Models carry restrictions. These models need 30-day data retention unless your organization qualifies to use them with ZDR, and acting as the advisor doesn't exempt them.

| Your situation | Advisor choice |
| --- | --- |
| Your organization and workspace meet the Covered Model requirement | Claude Opus 5.6, a Covered Model, is usable |
| You can't meet the requirement | Claude Opus 5.5, which isn't a Covered Model and can advise the same executors |

Choosing Claude Opus 5.6 without meeting the requirement causes the request to fail.

Switching between the two models doesn't change the tool's HIPAA status. The advisor tool is not HIPAA eligible, despite its ZDR eligibility. Both statuses describe calls to `/v1/messages` that use the `advisor` tool.